**Beyond data entry, can the QuickBooks plugin in Claude tell me anything about the state of my business?**

It can. With Intuit QuickBooks in Claude (United States, web and desktop), you can find out which customers owe you money and have Claude draft a reminder email about late invoices. You can check whether you have enough cash to cover payroll and bills. You can also ask for your profit and loss or cash flow, then follow up on anything that looks off.

Good starting prompts:

- "Catch me up on my books for November."
- "Can I cover payroll this month?"
- "Which customers owe me money?"

Some features depend on your QuickBooks plan.